Quest scripts at a game studio run to thousands of lines, and designers like watching them appear as Claude hands them to a file-writing tool. The studio is moving from the Claude API to Microsoft Foundry and wonders whether the live view will survive.

It rests on `eager_input_streaming: true`, a field on the tool definition that makes input fragments stream as they are generated instead of arriving after the whole parameter is done. The field is available for all models on Microsoft Foundry, as it is on the Claude API, Claude Platform on AWS, Claude Models on Google Cloud (Anthropic managed), Vertex AI and Amazon Bedrock (where some older deployments have returned a 400).

One thing to check is the network path: a proxy or gateway placed in front of the API may reject the field. The studio also keeps validating input before running the tool.